A solo consultant's agent needs to sign in to a few outside services, and he would rather not build his own secret storage or write code to renew expiring tokens.

Claude Managed Agents provides vaults for this. He creates a vault with a `display_name` and optional `metadata`, receives an ID prefixed `vlt_…`, and registers the third-party credentials once. When creating a session, he references the vault through `vault_ids`. Anthropic handles OAuth refresh.

Two properties matter before he stores anything. Vaults are workspace-scoped, so anyone with a workspace key can reference them; access is revoked by deleting or archiving. All secret values are also write-only: once submitted, they are never returned, so he cannot use the vault to look up a token he has lost.